Verifiable React, the Vite + React todo sample in anthropics/cwc-workshops, is run with four `bun` commands. After `bun install`, `bun run dev` serves the app at http://localhost:5199 and its verification dashboard at http://localhost:5199/verify. `bun run verify` runs the full verification matrix headlessly with vitest + jsdom, and `bun run typecheck` checks types.

```
bun install
bun run dev          # app on http://localhost:5199
                     # dashboard on http://localhost:5199/verify
bun run verify       # run the full verification matrix headlessly (vitest + jsdom)
bun run typecheck
```